**Q: Gap owners get Slack notices unless I switch them off, right? And how do I exempt one person?**

Right. In the gap-surfacer skill of the regulatory-legal plugin in Anthropic's claude-for-legal repository, owner notifications are on by default. To opt an owner out, leave the `owner_slack` field empty in the gap's entry in `gap-tracker.yaml`. That field normally holds the owner's Slack user ID or handle:

```yaml
owner: "[name from policy index]"
owner_slack: "[Slack user ID or handle, if known]"
```

Being on by default doesn't mean messages go out unattended. The skill still requires Claude to show you each Slack message and wait for your explicit yes before sending it.